# How to upgrade from Claude Sonnet 4.6 and keep adaptive thinking short

This procedure is for an app that calls Claude Sonnet 4.6 through the Messages API with adaptive thinking, which lets Claude decide per request whether to reason and how much. The app is moving to Claude Sonnet 5.5.

1. **Confirm where each version is available.** Claude Models on Google Cloud (Google managed) and Microsoft Foundry (hosted on Anthropic) support adaptive thinking on Claude Sonnet 4.6, Claude Sonnet 5, Claude Sonnet 5.5, Claude Sonnet 5.6, and Claude Haiku 5.5, so both versions can be compared on one platform. Microsoft Foundry (hosted on Azure) lists those models except Claude Sonnet 4.6, so only the target version is listed there.

2. **Set the thinking field in the request.**

```json
{
  "thinking": {"type": "adaptive"}
}
```

3. **Measure reasoning on real traffic.** Read `thinking_tokens` in each response's usage, as in this sample:

```json
{
  "usage": {
    "output_tokens": 505,
    "output_tokens_details": {
      "thinking_tokens": 163
    }
  }
}
```

4. **Cut excess reasoning with effort.** Effort is the level setting that steers how much Claude thinks. On Claude Sonnet 5.5, prompt wording doesn't reliably reduce thinking, so lower the effort level instead. Treat Claude Haiku 5.5 and Claude Fable 5.2 the same way if the app later routes requests to them.

5. **Rerun the same requests.** Compare how often Claude thinks, output tokens, latency, and answer quality before and after the change. Asking for less thinking can lower quality on tasks that need it.